**The most thorough history pruning among the Claude SDKs**

If you want the SDK to tidy a turn in which a refused request moved to another model, three languages go furthest. Ahead of the turn's final `fallback` block (the handover marker), they discard thinking blocks, `connector_text`, all `tool_use` blocks, and any `server_tool_use` that lacks a result. A `server_tool_use` with its result is not on that list. This is the behavior of the beta client-side fallback middleware named `BetaRefusalFallbackHandler` in C#, `betafallback.BetaRefusalFallbackMiddleware()` in Go, and `BetaRefusalFallbackInterceptor` in Java.